# What mcpdod holds in memory

`mcpdod`, the connection daemon of the MCP Inspector's mcpdo tool (v2), keeps the following in memory for each open connection for as long as it runs:

- the live MCP connection and, for a stdio server, the child process, whose parent is the daemon;
- the connection's resolved configuration, including stdio `env:` values pulled from the secret store;
- the OAuth tokens in use for HTTP connections.

The daemon also re-reads those OAuth tokens from the store when it re-dials a dropped transport.